Three outcomes typically mark the point where a startup has gone from being a bet to being a business: profitability sustainable enough that outside capital is no longer needed, readiness for an IPO, or acquisition. Each depends on systematic, auditable growth, a product moat that survives scrutiny, and an operationally mature, sustainable organization. These are the forms of the Scale-stage exit threshold in Anthropic's guide "The Founder's Playbook: Building an AI-Native Startup."